Which service should be updated first when a Claude model is heading for retirement? A breakdown of API usage by API key and by model helps answer that, because it locates the instances where an application still uses the deprecated model. Claude Console provides the breakdown as a downloadable CSV. To get it, go to platform.claude.com/spending/api-usage, the Usage page, and click the **Export** button.